Binder Gauntlet's guide (anthropics/life-sciences) notes that single-sequence and alignment-based structure predictors often disagree, and that selecting designs on score alone can leave a panel of 30 near-identical bundles. Its advice is to keep only the candidates that both predictors accept in the design pose and to report the disagreement rate. For variety, users ask for clustering by backbone shape with a cap per cluster, and ask Claude to state how many distinct clusters there are. The held-out check, in step 6 of the guide's procedure, decides.